**Checking and changing where the auto mode classifier runs**

A platform engineer runs Claude Code through Bedrock for a game studio. While comparing two setups, he wants to know whether a session's automatic checks happen on the server, and he wants a way to turn that off for one trial.

Both needs trace to Claude Code 2.1.278, which made the server-side classifier the default for auto mode. To see where a session stands, he types `/status` and reads the `Auto mode server` row, added in that release. It shows whether this session's auto mode classifier runs on the server.

Opting out takes one setting:

```bash
CLAUDE_CODE_AUTO_MODE_SERVER=0
```

The opt-out works on Bedrock, Vertex, Foundry and gateways. He should keep in mind that the server-side classifier is the one that does not charge for classifier overhead.